**Q: I'm new to using Claude for product work. If I ask it to look into our competitors, is there a way to get the results into Miro instead of copying them over from the chat by hand?**

There is, with the Miro connector listed on the claude.com marketplace. One of its use cases is called "Bring research onto the canvas". You have Claude research a topic, and it lays the findings out on a fresh Miro board. Competitors are one of the example topics on the listing, alongside user feedback, market trends and prior art. The findings can appear as diagrams, sticky notes, tables, docs and images, and the listing describes the resulting board as ready to share with your team.